Deprecation warnings and auto-complete come with typed constants, which is why Anthropic Java SDK code should favor `Model.CLAUDE_OPUS_5` and its siblings for values that the SDK already knows. For an undocumented or not yet supported value, a plain string can fill the gap until a release includes it. Many builder methods taking enum-like types have a `String` overload that calls the `of(...)` factory, making these two expressions equivalent:

```java
MessageCreateParams.builder().model("some-new-model");
MessageCreateParams.builder().model(Model.of("some-new-model"));
```